Two administrators at a university are deploying Claude Desktop on 3P with Amazon Bedrock. Noor's research staff will sign in to AWS inside the app, while Aleksei is running a small trial on a shared key. They want to know who has work to do in IAM Identity Center.

Noor does. In-app AWS sign-in and the named-profile approach both use IAM Identity Center to issue per-user AWS credentials, so she creates a permission set that allows Amazon Bedrock inference. She assigns it to the AWS account that hosts Amazon Bedrock and adds the users or groups who should have access. Aleksei skips creating the permission set, because the bearer-token approach doesn't need it. The identity provider sign-in approach skips it as well.